A research fellow writing her first study plan notices that the outline starts with a formal pledge about following the rules, and she wonders what it should say and how long it should be. She is using the clinical-trial-protocol skill for Claude Code from Anthropic's anthropics/healthcare repository.

The skill's foundation step, Step 2, tells Claude to write a Statement of Compliance with a target of about 50 lines. It must say that the trial will be conducted in compliance with three things: the protocol itself, International Conference on Harmonisation Good Clinical Practice (ICH GCP), and applicable state, local and federal regulatory requirements. The step supplies two template statements joined by "OR" and says to select one of them, so the draft carries a single version. The README cautions that the result is a preliminary protocol and does not constitute official FDA or IRB determination or approval.